Priya tests software for a cosmetics marketplace. She has written a dozen fake product reviews and seller messages with hostile instructions hidden inside, to see whether the shopping assistant can be tricked. Her first idea is to paste them into the demo catalog.

The commerce-trust-safety skill, part of the commerce-builder Claude Code plugin in the `anthropics/commerce-agents` repository, gives two rules for adversarial evals, which are tests that attack the agent on purpose. The first rule covers her case: poisoned listings, reviews, and messages live in eval fixtures that are merged in for a run, and they stay outside demo and catalog data.

Priya therefore saves her fake reviews and messages as fixture data belonging to the eval suite. They are merged in when an eval run happens, and the demo and catalog data never hold them.